`AI_AGENT` is an environment variable that Claude Code began setting for its subprocesses in version 2.1.120, released on April 28, 2026. Its stated purpose was attribution: with the variable present, the `gh` command-line tool could attribute its traffic to Claude Code. The variable was set by Claude Code itself in the environment of the processes it launched.